**How can my UI tell that a different model took over mid-response?**

*I render tokens as they stream and would like to show a small notice.*

Watch for a `fallback` block. With the client-side refusal fallback middleware (beta) in the Claude SDKs, a refused stream that gets retried isn't closed and restarted from your side. The middleware adds the fallback model's events to the stream you already have open, and puts a `fallback` block at each handover. Two handovers produce two blocks.

Don't use `message_start` as the signal, because the stream has only one, however many models contribute. For usage, wait for the final `message_delta`, which carries `usage.iterations`. This applies to Create a Message calls made through the beta namespace.